`origin`, the `SDKMessageOrigin` field that states a user-role message's provenance in the TypeScript Agent SDK, accepts two application-set forms:

```typescript
{ kind: "human" }
{ kind: "task-notification", subkind: "scheduled-trigger" }
```

The first marks what the user typed. The second marks a scheduled run that the application declares, which requires TypeScript Agent SDK v0.3.280 or later. The remaining kinds should be left to Claude Code and Anthropic servers. If an application sets one of them anyway, Claude reads the message as the user's by default.